Without a divider, a streamed summary of Claude's reasoning runs straight into the answer, and a reader cannot tell where one ends. The Claude API signals each boundary with its own stream event, sent as a new block begins and carrying that block's type, for example `thinking` or `text`. An Anthropic Python SDK loop can turn the type into a heading:

```python
for event in stream:
    match event.type:
        case "content_block_start":
            label = event.content_block.type
            print(f"\n[{label}]")
```

The event doing this work is `content_block_start`, and the heading text comes from `event.content_block.type`.